A team planning integration work around marked Claude output can leave its request building and response parsing untouched. The exception concerns sampling: on Claude Haiku 4.5, Claude Sonnet 4.5, Claude Sonnet 4.6, Claude Opus 4.5, Claude Opus 4.6, and Claude Opus 3 (model access on request), non-default values of `temperature`, `top_p`, or `top_k` might produce text with no mark. That matters to teams that depend on Anthropic's text watermark, which otherwise calls for no change to requests or to response handling.